**Keeping one managed marketplace from updating itself**

From version 20.24353.0 of Claude Desktop on third-party (3P), a plugin marketplace that an administrator adds in Claude Code's managed settings updates automatically unless something prevents it. Pinning prevents it: a marketplace whose `ref` is a full commit SHA doesn't get auto-update by default. For an unpinned marketplace, the administrator can switch the behavior off for that marketplace alone by adding `"autoUpdate": false` to its entry in the managed settings.